# When small distances defeat a full view

Claude perceives an image in patches of 28×28 pixels. Tiny text is one casualty of that granularity, and geometry is another. If two lines on a chart run about 8 pixels apart, their separation occupies a fraction of a single patch, and the question of which line is higher cannot be resolved at patch granularity. The region has to be magnified first.

A zoom tool supplies the magnification. It is a function, offered to Claude through the API, that crops a requested rectangle and returns it enlarged. The developer does not pick the regions in advance. Claude views the whole image, identifies the areas that need closer inspection, and re-reads them magnified, choosing for itself when and where to zoom.

The Claude Cookbook zoom-tool recipe, published November 22, 2025, measured the effect with a near-tie question tuned for claude-fable-5. On a generated chart, the Widget-A and Widget-E lines sat about 26 units apart at month 48, roughly 8 pixels, next to a real crossing. Without the tool, the model confidently named the wrong line in 36 of 40 recorded runs. With the tool, it zoomed in repeatedly, each crop tighter than the one before, and answered correctly in 40 of 40.

That result carries a condition. The contrast was built for claude-fable-5, the strongest chart reader in the recipe's benchmark, and smaller models missed the question much more often even when they could zoom. In the recipe's runs, claude-sonnet-5 called the crossing correctly only once in 10 attempts with the tool available. Zooming recovers the pixels, while judging an almost-touching crossing still depends on the model's visual reasoning.